A trivia game generates hints through the Claude API, and now and then a hint arrives after the round has ended. The developer sketches two fixes: cut off any hint that runs too long, or fire a backup request when the first is late.

These are limits and hedged requests, two levers for tasks far slower than the rest. A limit stops long work. A hedge starts a second attempt when a task reaches a deadline, and it is the lever for variance.

Each has a price. A stop that fires costs an answer, so that player gets no hint from the task. A hedge adds a second attempt's cost for each task that reaches the deadline, so the added spending follows how many hints run that late. The developer finds out why hints are slow before choosing, and can count on recorded runs how often a limit would fire.